Each Monday, a recurring Cowork job that a winery's export manager created drafts a shipment outlook in the cloud. The developer collecting these outlooks searches among conversations owned by automated agents, reasoning that nobody typed anything, and comes up empty.

Each cloud run of a Cowork scheduled task takes place in a session with the same owner as the task. Since the manager created the task in Cowork, the Compliance API treats those sessions as user-owned: `user` identifies her, while `agent_id` and `started_by_user` are both `null`.

The developer takes her user ID from List organization users and passes it in `user_ids[]` (1–10 values) to `GET /v1/compliance/apps/sessions/remote`. The filter matches the owning user, so the task's sessions come back along with her other remote sessions. The endpoint serves Claude Enterprise organizations and needs a Compliance Access Key with the `read:compliance_user_data` scope.